**Q: I'm new to equity research and trying out the initiating-coverage skill from anthropics/financial-services. How long is the report supposed to be, and how many visuals should it have?**

A: The skill's quality checklist sets the DOCX initiation report at 30-50 pages and 10,000-15,000 words, with pages counted in the final document. For visuals, it asks for 25-35 embedded charts, all of them actual PNG/JPG image files rather than text descriptions, plus 12-20 comprehensive tables. Placement is checked too: charts and tables should be interspersed throughout the report, not grouped at the end. If the document comes in under 30 pages, the instruction is "STOP and add more content".